**Claude Code has a Bash sandbox, so the git commands in our runner's Stop hook are contained by it, right?**

They aren't. Hooks run outside Claude Code's Bash sandbox, and that includes `stop-hook-nudge.sh`, the reference `Stop` hook script that prompts Claude to commit and push in self-hosted environments (public beta on Team and Enterprise plans). For that reason the script hardens its own git calls:

```sh
GIT_OPTIONAL_LOCKS=0
export GIT_OPTIONAL_LOCKS
git() { command git -c core.fsmonitor= -c core.hooksPath=/dev/null "$@"; }
```

With this, the script skips some git features that can start a program named in the checkout's git settings. It doesn't skip all of them. Don't count on the sandbox alone, and isolate sessions from each other as part of hardening your deployment.